To manage members and invites or read organization info programmatically, a Claude Enterprise (claude.ai) organization uses the Admin API. Those three groups are the only core endpoints that apply to it, so the core workspace and API key endpoints do not. Usage and cost data comes from the beta Usage and Cost Analytics API, which needs a key scoped `read:analytics`. The credential for Enterprise Admin API calls is made in claude.ai and is called an Enterprise Admin API key.